Paolo, a freight dispatcher, asks Claude for Outlook to search his whole mailbox for a carrier's quote. Claude finds nothing, though he remembers deleting the message last week and knows it's still recoverable. Another quote sitting in his inbox is missing from the results too.

Sensitivity label blocking explains both gaps. On Enterprise plans, an organization can choose Microsoft Purview sensitivity labels that Claude does not work with, for members signed in with an account in that Claude organization. Lists and searches in Claude for Outlook leave out email with a blocked label and email whose label cannot be read, which can account for the inbox message.

While the organization blocks at least one label, searches of the whole mailbox also leave out Deleted Items and Junk Email, and Claude may not be able to list subfolders. An empty result from Claude therefore does not prove that the message is gone.